**What's a "skill" in Claude, and how do I run one?**

A skill is a saved set of instructions for one task. An HR team might keep its onboarding checklist as a skill, for example, so nobody has to retype those instructions.

To run one, type `/` in a chat followed by the skill's name. If you've added Claude's Human Resources plugin, which installs a set of HR skills at once, you can type this in any chat:

```text
/onboarding
```

That skill generates an onboarding checklist and first-week plan for a new hire. A skill you save yourself runs the same way: one called first-week-plan is run by typing `/first-week-plan`.